**Getting 404 on `POST /v1/organizations/webhooks`. Wrong path?**

The path is correct. On this beta Claude API operation, which creates an organization webhook endpoint, a `404` has two known causes.

The first is a missing beta header. Any request without `anthropic-beta: webhooks-2026-10-07` gets a `404`, exactly as if the API did not exist, so the status code gives no hint that a header is the problem. Check that one first.

The second is access. Anthropic turns organization webhook endpoints on for each organization, and until yours has been turned on, requests return `404` even with the right header. Separately, organizations with HIPAA readiness enabled don't have this feature available.